**Q: Claude Cowork is mainly for big one-off projects, right? Small weekly chores seem beneath it.**

Anthropic's Claude Cowork product guide actually singles out recurring work. It says Claude Cowork, a version of Claude that runs multi-step tasks on your behalf, shortens the distance between "I need to do this" and "it's done," and that this holds especially for work that keeps coming back. The examples it names are weekly updates, meeting prep, catch-ups and triage. The guide describes these as the kind of work that never quite justifies its own tool. Its sample requests also include items such as a quarterly planning deck, but routine chores are squarely among the uses it highlights.